**Keeping environment settings while customizing `.openTelemetry(...)`**

*Chatty question, sorry. Ops manages our tracing options via the environment, and I need to pass my own options object to the Anthropic Java SDK client builder. How do I avoid throwing away what they configured?*

Use their configuration as your starting point. `OpenTelemetryOptions.fromEnv()` returns the tracing options read from the environment, and `.toBuilder()` on that object gives you a builder that already carries them. Change what you need and pass the result to `.openTelemetry(...)`:

```java
var envOptions = OpenTelemetryOptions.fromEnv();
var client = AnthropicOkHttpClient.builder()
    .fromEnv()
    .openTelemetry(envOptions.toBuilder()
        .tracerProvider(tracerProvider)
        .build())
    .build();
```

Here the tracer provider is set in code, and the other options that `fromEnv()` read are kept.